**The `page` parameter and `next_page` in List User Profiles**

`page` is the optional query parameter that holds the pagination cursor for the Claude API's List User Profiles endpoint, `GET /v1/user_profiles`. A cursor is a string that identifies which page of results to return. The first request omits `page`. Each later request sets `page` to the `next_page` value from the previous response. When no results remain, `next_page` is `null`.

```http
GET /v1/user_profiles
GET /v1/user_profiles?page=page_MjAyNS0wNS0xNFQwMDowMDowMFo=
```